Rate-limit headers on the Compliance API's list of cloud-run sessions don't always refer to the parent organization's shared limit. For one sort order, every request that clears the shared limit is also counted against a smaller limit specific to that order. The `anthropic-ratelimit-requests-*` values then show the limit that blocked the request or, when neither of these two did, the one closer to exhaustion. The remote session list parameter that triggers this is `order_by=updated_at`.